Frontend prompting for Claude Opus 4.8 can be brief. The model generates distinctive, creative front ends with less guidance than previous models, for which Anthropic recommended the lengthier snippet in the frontend-design skill to avoid the generic patterns users call "AI slop". This short block works well:

```text
<frontend_aesthetics>
NEVER use generic AI-generated aesthetics like overused font families (Inter, Roboto, Arial, system fonts), cliched color schemes (particularly purple gradients on white or dark backgrounds), predictable layouts and component patterns, and cookie-cutter design that lacks context-specific character. Use unique fonts, cohesive colors and themes, and animations for effects and micro-interactions.
</frontend_aesthetics>
```